An agent request might carry tool definitions, system instructions, an image from the user, earlier text replies, and a history of tool calls with their results. Claude prompt caching can cover all of these. Images and documents count when they sit in user turns; text, tool use and tool results count in both user and assistant turns. A text block with no text in it does not qualify. Caching happens automatically or through a `cache_control` marker on items in `tools`, `system` or `messages.content`.